**Questions and answers about warnings from the Security Guidance plugin**

Security Guidance is a Claude marketplace plugin that warns about potential security vulnerabilities when Claude edits files. The answers below follow its marketplace listing.

**What happens when Claude writes code that uses `innerHTML`?**
The plugin raises an alert about XSS risks. XSS is short for cross-site scripting, an attack in which untrusted content runs as script in a web page. Use of `dangerouslySetInnerHTML` also prompts an XSS alert.

**Does the plugin pay attention to workflow files?**
It does. Among the listing's example warnings is one about GitHub Actions injection, which appears when workflow files are edited.

**Will the same warning keep appearing?**
It will not repeat within a session. Security Guidance scopes its warnings to the session, and a user sees each warning once. If the XSS alert for `innerHTML` has already been shown, the user does not see that same alert again during the session.

**Does one warning hide the others?**
The once-only rule applies to each warning. A user who has seen the XSS alert can still see the GitHub Actions injection warning when Claude goes on to edit a workflow file in that session.

**How many installs did the plugin have?**
The install count shown on the Claude marketplace listing for Security Guidance was 241,800.